The `webhook-id` header on a Claude Managed Agents webhook delivery holds the same value as the payload's top-level `id`, exposed as `event.id`. It identifies the event rather than the attempt, so every attempt to deliver that event repeats it. Because an endpoint can receive one event more than once, handlers should dedupe on this value. In Python with the `anthropic` SDK and Flask, where `seen_event_ids` is your own set of handled IDs:

```python
event = client.beta.webhooks.unwrap(
    request.get_data(as_text=True),
    headers=dict(request.headers),
)
if event.id in seen_event_ids:
    return "", 204
seen_event_ids.add(event.id)
```